Before committing a tenant-level Config change in Claude for Government, an administrator can check its effect organization by organization, with each one's current value and the value it would receive. The check works on an edited but unsaved setting on the tenant Config page, and it is not offered where values are hidden for security reasons, as with settings that can hold authorization tokens. The control to select is **Preview impact**.